**Q: Model string for Claude Mythos 5.2? Same on every cloud?**

Almost. Four of the five platforms use `claude-mythos-5-2`, and Amazon Bedrock is the exception.

| Platform | Model ID |
| :-- | :-- |
| Claude API | `claude-mythos-5-2` |
| Microsoft Foundry | `claude-mythos-5-2` |
| Claude Models on Google Cloud (Google managed) | `claude-mythos-5-2` |
| Claude Models on Google Cloud (Anthropic managed) | `claude-mythos-5-2` |
| Amazon Bedrock (bedrock-runtime) | `global.anthropic.claude-mythos-5-2` |

If you move a workload from the Claude API to Bedrock's bedrock-runtime, add the `global.anthropic.` prefix to the ID. Knowing the string is not enough to use the model, since Claude Mythos 5.2 is available only to organizations verified through Anthropic's verification programs.